**My Claude Code skill has a huge API reference pasted into SKILL.md. Does it all have to live in that one file?**

No. In Claude Code, a skill is a directory, and only `SKILL.md` is required. You can put other files beside it and let `SKILL.md` serve as the overview and navigation:

```text
my-skill/
├── SKILL.md (required - overview and navigation)
├── reference.md (detailed API docs)
├── examples.md (usage examples)
└── scripts/
    └── helper.py (utility script)
```

Splitting it this way keeps the main file down to essentials. Large reference docs, API specifications and collections of examples then stay out of context on runs that don't need them, and Claude reaches for the detail only when the task calls for it. Mention each supporting file in `SKILL.md` so that Claude knows what it holds.